**Can I fill in my Claude API cost spreadsheet with the prices I remember from last quarter?**

No. Remembered rates or figures, for any Claude model, are not a source for a cost audit. Before a dollar amount, a multiplier or a published figure goes into your report or your code, fetch two current Anthropic pages. The Pricing page has the per-model rates and multipliers. The Cost Optimization page has the current measured expectations and the starting-model recommendation. Note which pages you fetched and when, and cite the page beside each figure you take from it. If a fetch fails, say so in the report. A number from memory is the last resort: use one only when nothing else is available and a number is still wanted, and label it "unverified - from memory" everywhere it appears.